Launch is on Monday for a ticketing platform's support assistant, and the operations engineer wants a history of activity in the organization from the first day. His plan is to turn on recording "whenever someone asks for it."

That plan would leave a permanent gap. On Claude Models on Google Cloud (Anthropic managed), the Compliance API doesn't record activity events while it is off, and events from that period can't be recovered afterwards. Recording has to be on before the activity he cares about happens.

The setting belongs to the Anthropic organization that account setup created for the Google Cloud project. To change it, he opens the Claude Console, goes to the Compliance page at `platform.claude.com/data-controls/compliance`, and uses the **Compliance API** toggle. The Activity Feed is available through the API, using the base URL without the workspace.